Session creation starts failing with a 400 right after a cookbook publisher's developer adds a second goal. The same request now asks for an ingredient index and a glossary, each as a separate graded target, and no session appears at all.

Those targets are outcomes in Claude Managed Agents (beta): `user.define_outcome` events that pair a task `description` with a `rubric` for a separate grader. The `initial_events` array, which seeds a session at creation, accepts a single one. More than one `user.define_outcome` in that array rejects the whole create request with a 400, so neither goal goes through.

A second mistake produces the same result. A `user.define_outcome` in `initial_events` that has no `rubric` also gets the entire create rejected with a 400. The fix is to leave exactly one outcome event in the array and give it a rubric, in either the text or the file form.